Rejecting a more advanced model for a Claude customer support chatbot purely because its base latency is higher can be premature. When the customer sees the answer building up on screen, the longer processing time has less impact on their experience. In some cases, though not all, that mitigation is enough to make the slower model workable for support conversations. The feature that delivers the reply progressively and opens up this option is streaming.